**Q: Argo CD syncs our Helm charts. Can I count on it to refuse a tampered Claude Enterprise MCP tunnel chart?**

No. Anthropic's release workflow signs three things for MCP tunnels: the Helm chart, the `tunnel-gateway` image (the proxy), and the `tunnel-client` image. Argo CD never checks those signatures, and neither do Helm or Docker, so the check is a separate job that belongs to you as the deploying engineer.

Use cosign 3 or later, and verify two things for each artifact: its signature, with `cosign verify`, and its provenance, with `cosign verify-attestation --type slsaprovenance1`. Do this ahead of every install and every upgrade of the tunnel stack.